**When a tunnel certificate has to be issued again**

A server certificate that you made for a Claude Enterprise MCP tunnel can't be deployed if any of its three results (trust, hostnames, key) is absent. In that case, hold the CA certificate and the server certificate up against the certificate requirements, then issue one that passes. For the key result, a passphrase prompt counts as a failure, and so does seeing no `key matches` from this OpenSSL 3 comparison:

```bash
[ "$(openssl x509 -in tls.crt -noout -pubkey)" = "$(openssl pkey -in tls.key -pubout)" ] && echo "key matches"
```